An IT support technician, Noor, received three tickets quoting "Due to unexpected capacity constraints, Claude is unable to respond to your message. Please try again soon." She opened Claude's status page, status.claude.com, found nothing listed, and suspected the page was behind.

An empty status page is expected here. Capacity constraints, which occur when Claude's infrastructure faces high system-wide demand, do not appear on the status page because they represent normal load management rather than technical problems. The page is for confirmed service incidents.

Noor can tell her colleagues that the system is functioning normally, that these constraints are temporary and typically resolve as demand patterns shift throughout the day, and that they should try their message again in a few minutes. Refreshing the status page will not show when the constraint clears.